Getting access begins with a waitlist, followed by an invitation email that should be opened on a phone. That email leads to setup steps for iPhone or Android, and the sign-in uses the person's existing Claude account. The result is Claude Duet, a proactive agent in research preview that ships as its own iOS and Android app. Someone at a computer whose account has access can reach Claude Duet through the web at claude.ai.